**Briefing: credentials in the Zoom Meeting SDK for Web, Client View**

*Scope.* This briefing covers what a web app presents when it joins a meeting through `ZoomMtg.join()`, the join call of Client View (the SDK's full-page interface), as documented by the zoom-meeting-sdk-web skill in the partner-built Zoom plugin of Anthropic's knowledge-work-plugins repository.

*The signature.* Every join carries a JWT signature generated on a backend server; the SDK Secret must never appear in frontend code. Inside the signature are the app identifier (`sdkKey`, or `clientId` for newer apps), the `meetingNumber`, and the `role`, where 0 means participant and 1 means host. It also holds three timing claims: `iat` for the issued-at timestamp, `exp` for the expiration timestamp and `tokenExp` for the token expiration.

*Authentication parameters.* Four further parameters of `ZoomMtg.join()` deal with authentication:

- `passWord` carries the meeting password. The W is a capital letter.
- `zak` carries the host's ZAK token, which is required to start a meeting.
- `tk` carries a registration token, when registration is required.
- `obfToken` carries the App Privilege Token, also called OBF, for the 2026 requirement.

*Change to plan for.* The skill includes a notice marked IMPORTANT and labeled March 2026. It says that apps joining meetings outside their own account will require either an App Privilege Token (OBF) or a ZAK token. In Client View those two tokens travel in `obfToken` and `zak` respectively, so an app that joins meetings belonging to other accounts will need to supply one of them alongside its signature.